**Q: We want a shopping assistant for customers and also an internal tool for our store team. I'm assuming Anthropic's commerce blueprint treats those as two separate architectures. Is that right?**

No, they share one. Anthropic's open blueprint for commerce agents on Claude uses the same architecture, tools, and setup for customer-facing and internal agents, with a presentation layer for both. The customer-facing kind is called a consumer agent, and the internal kind is called a merchant agent. Teams pick the skills they need, tuned to their industry. A shopping assistant might take the consumer skill for cart actions and checkout, while the store team's tool might take the merchant skill for sales analytics and insights.